More than 250 million assets and over a million paying subscribers are the figures that Anthropic's case study gives for an AI creative platform headquartered in Málaga, Spain. The platform brings together generative models for images, video, audio and 3D from many providers, wraps them in collaborative workflows for professionals and puts custom agents on top. It was known as Freepik until its relaunch in April 2026, and its name today is Magnific.